The production checklist in the Zoom plugin's pre-built video UI guide has eight items for an app using the Zoom Video SDK UI Toolkit. JWT (session token) generation must be server-side only. The app should clean up on component unmount with `uitoolkit.destroy()`, handle errors from network issues and show loading states during the JWT fetch. Testing should span Chrome, Firefox, Safari and Edge, with mobile responsive testing added if the app targets mobile. HTTPS should be enabled for production, and SDK credentials belong in environment variables.